Tushara Fernando's Code with Claude London session on Man Group, titled "Building signals that trade themselves," covers governance as well as trading signals. Its description says that the audience will walk away with "the governance model that lets compliance say yes to AI on your most load-bearing workflows." The model is drawn from Man Group, a regulated investment firm that used a governed skills framework with Claude Code.